The Hostinger Connector plugin includes support for Hostinger VPS servers. From Claude Code, Claude can control a VPS's firewalls, its snapshots and its monitoring. One of the example prompts given for the plugin shows the monitoring side: "show VPS metrics for the last 24 hours". The user describes the task and Claude chooses the tool for it.